The `review-issue` command in Anthropic's claude-cookbooks GitHub repository closes with three example response templates under the heading "Example Responses." They are a Bug Report Response, a Question Response and a Proposal Decline Response. Each is written as a sample comment for a GitHub issue and greets the issue's author with the placeholder `@username`.